Planning backups for a genealogy research agent, a developer lists everything on her servers that might be irreplaceable. She runs self-hosted sandboxes for Claude Managed Agents (beta), and the agent's saved family-tree notes show up under `/mnt/memory/`. Is that folder the original?

It is a working copy. Anthropic hosts memory stores, version history included, even when the sandbox is yours. Once a session attaches a store, the worker (your process that serves the session) keeps the copy under `/mnt/memory/`, syncs changes back to the hosted store, and deletes the copy when it finishes with the session.

One case does need her attention. If a worker exits without running its teardown, the copy stays on disk, and removing such leftovers is her job. Her maintenance plan therefore needs a cleanup step for that path.